An eval for a Claude workload may be too small to split into two groups that each support the latency percentile being measured. In that case nothing is reserved: the final re-run of the chosen results goes over the tasks already used, in a fresh pass, and the report discloses it. Only when each group would retain enough tasks does a measured latency search, which weighs many changes on the eval, hold some back as tasks set aside for the final re-run.